**I keep seeing 96.5% attached to Claude Fable 5.2 at `high` on SWE-bench Pro. Is that its reported score?**

Not quite: 96.5% is what the `high` effort run would score if one attempt were left out. A safety monitor in Anthropic's evaluation environment stopped that attempt before it finished. The changes it had made by then passed the tests, yet Anthropic counted it as a failure.

Separately, 8 of the 463 Claude Fable 5.2 attempts at `high` were cut off by the cap of 16,384 tokens per turn, and those also count as failures. No attempt at `low` effort was cut off by the cap. Each setting had a single run, on Anthropic's own subset of the coding benchmark.